**Q: I'm an admin on our claude.ai Team workspace. If I import into Claude Desktop, do I get the whole team's chats?**

No. A claude.ai import into Claude Desktop on third-party (3P), the mode in which the app runs against your organization's own inference provider, carries only the data of the person who runs it: your own conversations, your own projects, and your own memory. Content that belongs to other members of the workspace is not part of your export, so none of it arrives in your local session store. If your teammates want their history in Claude Desktop on 3P, their chats and projects will not come through your import.